On Monday the restaurant group's sales report still shows Friday's numbers. Kwame, the IT generalist on call, sees that the Power BI data update failed over the weekend. He knows that someone renamed a column in the ordering system, and he also suspects the connection to the on-site server.

For this situation the Power BI Skills - Automations.app plugin, available in the Claude marketplace, includes power-bi-refresh-triage. Its listing says the skill is for diagnosing Power BI semantic-model refresh failures, stale reports, gateway issues, and source changes. A semantic model is the data model behind a report, and a gateway links Power BI to data such as Kwame's server. His case touches all four items: the failed update is a refresh failure, Friday's numbers make a stale report, the connection is a possible gateway issue, and the renamed column is a source change. The listing's "Add to Claude" link adds the plugin.